Dmitri's startup builds on GitHub Actions, a service used by countless other companies. He is editing the conditions under which his workflows obtain Claude API tokens and wonders how to make them identify his company alone.

Those conditions are the `match` object of a federation rule, which binds an external OIDC identity to Anthropic. For well-known shared issuers (GitHub Actions, GitLab, Buildkite, Terraform Cloud and Google), the Claude API requires the rule to constrain tenant identity. Any one of three forms satisfies this:

- an identity-bearing claim;
- a tenant-pinning subject prefix, such as `repo:YOUR_ORG/...`;
- a CEL condition that references one of those identity claims, such as `claims.repository_owner`.

Dmitri picks the prefix and sends it to the beta Update Federation Rule endpoint with an `org:admin` OAuth token. Because `match` is replaced whole, he includes every matcher that he wants:

```json
{"match": {"subject_prefix": "repo:YOUR_ORG/"}}
```